**How a Remote Control session's title updates**

A Claude Code Remote Control session's title can change after the session starts. When you set no explicit name, Claude Code updates the title to reflect your prompt as soon as you send one. Renaming also carries back to your machine: if you rename the session from claude.ai or the Claude app, Claude Code updates the local title shown by this command.

```bash
claude --resume
```

Remote Control is the feature that lets those web and mobile interfaces continue a session running locally.